**Worked example: a payments review with Pine Labs Payments Assistant**

This example follows a finance analyst whose Pine Labs merchant account is connected to Claude through Pine Labs Payments Assistant, a plugin in the Claude marketplace. The requests are illustrative, and each uses a capability that the plugin's listing describes.

*First request: a payout.* The analyst has the UTR of a settlement and asks, "Which transactions make up this payout?" The UTR is one of two ways to look up settlements, the other being a date range. The plugin checks the settlement's status, its amount and the transactions that compose the payout.

*Second request: one transaction.* An entry in the payout needs a closer look, so the analyst supplies its transaction ID. The plugin can search for a transaction by ID. It can also find an order by the Pine Labs order ID or by the merchant's own reference, and it shows full status and the payment-method breakdown.

*Third request: the wider period.* The analyst asks for orders and refunds across last week, which the plugin can pull over a date range.

*Fourth request: performance.* To finish, the analyst asks for the transaction success rate, which the plugin checks over a recent window.

Suppose the review shows that a customer is owed a refund. The plugin cannot issue it. Its payments, settlement, subscription and reporting tools only retrieve and explain data, and according to the listing none of the connector's tools can issue refunds, move funds or modify the account.